**When thinking helps a computer use model, per Anthropic's May 2026 article**

"Best practices for computer and browser use with Claude," which Anthropic published on May 13, 2026 for the Claude 4.6 family and Claude Opus 4.7, lists four situations in which thinking helps most. The first is planning a multi-step sequence before starting, as in "I need to open Settings, navigate to Privacy, then disable tracking." The second is recovering from an unexpected UI state, such as a dialog that wasn't anticipated. The third is cross-referencing what's on screen with the task instructions, and the fourth is completing challenging projects on professional software.